**Questions and answers: writing paths for the Claude Code sandbox**

*How does Claude Code interpret a path in a `sandbox.filesystem` list?*
The prefix decides, both in those lists and in `credentials.files`. A path starting with `/` is absolute from the filesystem root, so `/tmp/build` stays `/tmp/build`, and the `//path` form is absolute as well. A path starting with `~/` is relative to the home directory, so `~/.kube` becomes `$HOME/.kube`.

*What about `./` or a bare name?*
That depends on the file. In project settings the path is relative to the project root, which makes `./output` in `.claude/settings.json` resolve to `<project-root>/output`. In user settings it is relative to `~/.claude`.

*Can I reuse a path from a Read or Edit permission rule unchanged?*
Check its leading slash first. Permission rules treat `//path` as absolute and `/path` as project-relative, whereas sandbox filesystem paths follow standard conventions and treat `/path` as absolute. A sandbox entry meant to be project-relative must be written `./path`.

*Does a trailing slash matter?*
It does not for directories in the `sandbox.filesystem` lists. Claude Code removes it, so `~/.aws/` and `~/.aws` match the same directory.

*My path is written correctly. Why might the sandbox still skip it?*
One reason is an excluded settings source. When `--setting-sources` or the Agent SDK's `settingSources` option leaves a source out, the sandbox doesn't receive that source's `filesystem` entries, its `Edit` rules, or its `Read` deny rules.